Ranked by how many models they list for Messages API classifier refusals (declines made by safety checks), the three AWS platforms run from eight to nine to eleven. Amazon Bedrock has the eight and Claude Platform on AWS has the nine. The eleven are Claude Haiku 5.5, Claude Sonnet 5.6 and 5.5, Claude Opus 5.6, 5.5 and 5, Claude Mythos 5.2 and 5.1, and Claude Fable 5.2, 5.1 and 5, all with the status Available on Amazon Bedrock (bedrock-runtime).